# Design note: tool execution for Claude Managed Agents in the TypeScript SDK

**Scope.** A team runs Claude Managed Agents sessions from the Anthropic TypeScript SDK and must pick an SDK version and a concurrency setting. Two releases from December 2026 bear on the choice.

**Platform.** Version 1.16.0 (2026-12-01) added support for Claude Managed Agents on Amazon Bedrock, so a Bedrock deployment needs that version or a later one. The `storage_not_ready` error code arrived in the same release.

**Concurrency.** Version 1.16.0 also gave `maxConcurrentCalls` to two components, the session tool runner and the environment worker. The option has three cases:

- Left at its default, calls run one at a time.
- Set above 1, the calls of different session threads run concurrently.
- Set to `null`, those calls run concurrently with no limit.

```ts
const bounded = { maxConcurrentCalls: 4 };
const unlimited = { maxConcurrentCalls: null };
```

Upgrading changes nothing here until the option is set, and the concurrency applies to calls from different session threads.

**Async tools.** These are a separate addition from version 1.19.0 (2026-12-09). That release brought `status` on tool results, the `wait_20261101` tool and `capabilities.async_tools`. On the Managed Agents side, it put `async_tools` on sessions and on deployments, and `permission_policy` on custom tools.

**Decision.** The team wants Amazon Bedrock, concurrent calls across session threads and `permission_policy` on its custom tools. The first two are covered by 1.16.0, while the third sets the floor at 1.19.0. The team requires 1.19.0 and sets `maxConcurrentCalls` to 4, because it prefers a bound to the unlimited `null` setting.